A media company's asset collector retries the same failed downloads every night. The stuck items are outputs created inside Claude conversations, and nobody knows which ones to give up on.

For a 404 on a generated file (`claude_gen_file_...`) or artifact version (`claude_artifact_version_...`), Anthropic's Compliance API resolves the question through the originating chat. The collector looks it up with Get chat messages and follows the first match:

1. If `deleted_at` is populated, or a `claude_chat_deleted` activity in the Activity Feed names the chat, the content is gone. The ID leaves the queue.
2. If the lookup returns 404, it is handled as a chat-not-found error.
3. If the chat isn't deleted, the collector confirms the ID against the `generated_files` and `artifacts` arrays on the chat's messages. A file no longer listed might have been deleted on its own.